The admin role in an organization is what permits archiving an MCP tunnel in the Claude Console. That role also covers creating tunnels, rotating the tunnel token, and managing certificates. The developer role is limited to reading: it can view the **MCP tunnels** page and each tunnel's details but cannot change them. MCP tunnels on Claude Platform route traffic to MCP servers in a private network and are currently in research preview.